An inventory-forecasting tool has long analyst conversations that began on `claude-opus-5`, and its maintainer wants to continue them on `claude-fable-5-1`. He knows the Claude API verifies that history preceding a replayed `thinking` block hasn't been altered (the prefix check), and he fears that a different model name in the request counts as an alteration. His workaround is to force every analyst to open a fresh chat.

That workaround is unnecessary. A thinking block's `signature` carries a conversation record, and the request's `model` field is not part of that record. Changing the field is not an edit, so a model switch by itself never fails the prefix check. He can update `model` and send the same history. Whether the earlier reasoning gets used is settled separately by the model check, and Claude Fable 5.1 does read thinking produced by Claude Opus 5.